The 2026 State of AI Agents Report on claude.com lists four deployment challenges that ranked below its top three of integration, cost and data. Security or compliance concerns were cited by 40% of respondents, employee resistance or training needs by 39%, and lack of internal expertise or skills by 35%. An unclear ROI (return on investment) or business case was cited by 20%. Respondents were reporting challenges their organizations had encountered or anticipated encountering when deploying AI agents.